**First time setting up an S3 bucket for Enterprise Frontier Safeguards with Terraform. What versions do I need, and what do I actually type?**

You need Terraform 1.5 or later and AWS provider 5.x or 6.x; the file pins the provider to `>= 5.0, <= 6.75.0`. Take the Terraform file that the Claude Console gives you for Enterprise Frontier Safeguards (EFS) and leave it unmodified. Put it alone in a directory, using a separate directory for every bucket, and use credentials for the AWS account that will own the bucket. In bash or zsh:

```bash
terraform init
AWS_REGION=us-east-1 terraform apply -var "bucket_name=<bucket name>" \
  -var "organization_id=<organization id>" -var "region=us-east-1"
```

Swap the region if the Console's command names a different one, and read the plan before approving it. Once the apply completes, press "Test setup" in the Claude Console.